Selecting **Organization** from the dropdown menu at the top of the page is the step to try when a Claude Console admin opens `platform.claude.com/data-controls/privacy`, arrives on a page with such a menu, and can't see the HIPAA option. The address leads to the Data privacy page or, if it opens a different one, to the page that holds the option. Seeing it takes an organization admin with the HIPAA management permission. The option is the **HIPAA compliance** card, the start of a permanent, self-serve enablement for the Claude API.